New certificate deployed, a developer for a sports league's fixture-planning tool is ready to test, but hasn't touched the running workloads in either Kubernetes cluster.

On a Helm install of a Claude Enterprise MCP tunnel where you supplied the server certificate, a separate step stops the old certificate from being served after you deploy one from the new certificate authority (CA). In each cluster, restart the deployment (this uses the install name `mcp-tunnel`):

```bash
kubectl -n mcp-tunnel rollout restart deployment/mcp-tunnel
```

Then wait for two things: the rollout ends, and this listing shows no old pod:

```bash
kubectl -n mcp-tunnel get pods -l app.kubernetes.io/component=gateway
```

The league has two clusters, so both get the restart and the wait. The tool-call test follows once each install serves the new certificate.